"What do I have to sign up for?" asks a developer who has a weekend to prototype a crossword-hint generator. She would also like to see Claude answer a few sample clues before installing anything on her laptop.

The Claude API has two prerequisites. The first is a Claude Console account, at `https://platform.claude.com/`. The second is a way to authenticate, which for code on her own computer means signing in with the CLI:

```
ant auth login
```

Her sample clues don't have to wait for any code. The Claude Console includes a playground at `platform.claude.com/playground`, where a developer can try the Claude API in a browser first. She can test her crossword prompts there, then set up authentication and start calling the API from her own program.